**Q: I'm fairly new to squidpy. I ran DestVI and now have a proportion column for each cell type. How can I look at four of them in one figure?**

Create a matplotlib grid and draw one spatial plot into each axis. DestVI estimates cell type proportions per spot, and the spatial transcriptomics reference in the scvi-tools skill of the Bio-Research plugin (anthropics/knowledge-work-plugins) stores them in `obs` columns named `prop_` plus the cell type. It makes a 2×2 grid and calls squidpy's `sq.pl.spatial_scatter` once per cell type:

```python
import matplotlib.pyplot as plt

cell_types = ['T_cell', 'Tumor', 'Fibroblast', 'Macrophage']
fig, axes = plt.subplots(2, 2, figsize=(12, 12))

for ax, ct in zip(axes.flat, cell_types):
    sq.pl.spatial_scatter(
        adata_spatial,
        color=f'prop_{ct}',
        ax=ax,
        title=ct,
        show=False
    )

plt.tight_layout()
```

Replace the four example names with cell types from your own reference.